Interpreting a matter's risk and materiality fields correctly requires a risk calibration, and in Anthropic's litigation-legal plugin that calibration is kept in `~/.claude/plugins/config/claude-for-legal/litigation-legal/CLAUDE.md`. The matters themselves are recorded in `~/.claude/plugins/config/claude-for-legal/litigation-legal/matters/_log.yaml`, which is treated as the source of truth. Both files, the log for the data and the configuration for reading it, are loaded by the plugin's portfolio rollup skill, `/portfolio-status`.